**Q: I've planned my segments for a QuickDesign talking-avatar video. How do I actually start rendering, and do I need to switch audio on?**

The QuickDesign plugin's UGC video pipeline starts with Segment 1 alone, generated first and sequentially. It is a standard Seedance R2V (reference-to-video) call with native audio; the pipeline's default model is `seedance-2.0-r2v`.

```bash
quickdesign video generate \
  --provider seedance \
  --reference-image <seg1-ref.png> \
  --aspect-ratio 9:16 --duration <Ns> --resolution 1080p \
  --wait -o <seg1.mp4> \
  -p '<prompt using @Image1 reference syntax>'
```

You don't need to turn audio on, because `--generate-audio` is on by default. Segment 1 has to come first since, in a multi-segment video, its audio is later extracted and passed to the remaining segments as a voice reference.